Tomás is debugging an internal assistant workflow and wants to reread what Claude told a colleague yesterday. He opens the telemetry records and finds only a length where he expected the message text.

This is the behavior that Claude Code 2.1.332 introduced. In Claude Code's OpenTelemetry output, the `tool_input` field records the input passed to a tool. The release changed `tool_input` to show only the length of text sent through SendUserMessage or Cowork's message tool. The exception is when response logging is on.

To see more than a length for these messages in later sessions, Tomás turns on response logging:

```
OTEL_LOG_ASSISTANT_RESPONSES=1
```

With response logging off, text sent through those two tools appears in `tool_input` as a length alone. The change names only SendUserMessage and Cowork's message tool.